The Monk MCP server, according to its listing in the Claude marketplace, enables AI assistants to connect directly to a user's Monk instance. Once connected, the user gets work done through natural language. The listing gives checking balances and verifying collections as examples of that work and indicates that other tasks are possible too. Monk here refers to the Monk Finance Platform.